A skill in Claude in Chrome can hold a prompt for reuse. Once a prompt works well, such as one for cleaning promotional emails out of an inbox, the user asks Claude to save it as a skill. The next time, typing "/" lets the user select it instead of rewriting the whole prompt. Users who still have the classic side panel can click the shortcut icon below the prompt, which saves it as a shortcut.